Tier 2 of the research agent hosting example in Anthropic's claude-cookbooks repository is the Modal deployment. It takes the `hosting/Dockerfile` image, the same one used by the local Docker and Kubernetes tiers, and runs it on Modal through `modal.Sandbox`. According to the cookbook, this setup provides a public HTTPS URL and scale-to-zero, and leaves no infrastructure to manage.